**Q: Claude 3.5 Sonnet batch rates at launch?**

Anthropic's October 8, 2024 announcement of the Message Batches API listed Claude 3.5 Sonnet at $1.50 per million input tokens and $7.50 per million output tokens, written as $1.50 / MTok and $7.50 / MTok, where MTok means a million tokens. These were the batch prices; the Message Batches API processes queries asynchronously at a 50% discount compared with standard calls. In that announcement Anthropic described Claude 3.5 Sonnet as its "most intelligent model to date" and gave it a 200K context window.